ROADMAP.md is a file in Anthropic's GitHub repository anthropics/claude-code-action, and it carries the title "Claude Code GitHub Action Roadmap". It was written while the Claude Code GitHub Action, an action that answers questions and implements code changes on GitHub PRs and issues, was in beta. The document outlined the path from that beta to `v1.0`. It cautioned that its items are not necessarily listed in priority order, and that the plan is subject to change based on user feedback and development priorities.